A surveyor's in-house programmer exposes a mapping function to Claude as a tool. One input is a bare float, and she has been cramming explanations of each input into the tool's overall description because she saw no place to explain a single field.

The Python Agent SDK has such a place. In the `input_schema` of the `tool()` decorator, wrapping a type in `Annotated[type, "description"]` sets that field's description. This works in two of the schema forms, the simple type mapping and the TypedDict class:

```python
from typing import Annotated, TypedDict

# Simple type mapping
schema = {"latitude": Annotated[float, "Latitude coordinate"]}


# TypedDict class
class PointArgs(TypedDict):
    latitude: Annotated[float, "Latitude coordinate"]
```

In both versions `latitude` keeps the type `float` and gains the description "Latitude coordinate". She passes either `schema` or `PointArgs` as `input_schema`, and the tool's `description` argument goes back to saying what the tool does.